Existing Model Context Protocol (MCP) groups did not have to change how they worked on the day the new governance rules were accepted. Working Groups and Interest Groups alike carried on with the processes they already had while their charters were being drafted. That allowance covered the 8-week charter transition period defined in SEP-2149 (MCP Group Governance and Charter Template), a Final Process SEP with a creation date of 2025-01-15.